# Worked Example: The `_meta` Block of an MCP `tools/call` Request

The Model Context Protocol (MCP), revision 2026-07-28, is stateless, so each request carries its own context in a metadata object named `_meta`. Consider this call:

```json
{
  "jsonrpc": "2.0",
  "id": 2,
  "method": "tools/call",
  "params": {
    "name": "get_weather",
    "arguments": { "location": "New York" },
    "_meta": {
      "io.modelcontextprotocol/protocolVersion": "2026-07-28",
      "io.modelcontextprotocol/clientInfo": {
        "name": "ExampleClient",
        "version": "1.0.0"
      },
      "io.modelcontextprotocol/clientCapabilities": {},
      "traceparent": "00-0af7651916cd43dd8448eb211c80319c-00f067aa0ba902b7-01"
    }
  }
}
```

Two entries are mandatory on every request: `io.modelcontextprotocol/protocolVersion`, a string, and `io.modelcontextprotocol/clientCapabilities`, of type `ClientCapabilities`, here an empty object. They tell the server which version and capabilities apply without reference to earlier traffic on the connection. Delete either one and the request is malformed. The server MUST then reject it with JSON-RPC error `-32602` (Invalid params), and over HTTP the status MUST be `400 Bad Request`.

`io.modelcontextprotocol/clientInfo` is optional, although clients SHOULD send it each time unless specifically configured not to. Its type is `Implementation`, which gives the client's name and version. The server can display or log "ExampleClient" and use it for debugging, but the protocol does not verify the claim. The server SHOULD NOT alter its behavior or make security decisions on it, and the same caution applies to a client reading `io.modelcontextprotocol/serverInfo`.

The example omits the other optional field, `io.modelcontextprotocol/logLevel`. That field has type `LoggingLevel` and sets the minimum log level the server should emit for this one request.

`traceparent` has no prefix. Together with `tracestate` and `baggage`, it is an exception to the prefix requirement, reserved for propagating OpenTelemetry trace context. When present, `traceparent` and `tracestate` MUST follow W3C Trace Context and `baggage` MUST follow W3C Baggage. The exception preserves compatibility with existing implementations and the OpenTelemetry semantic conventions for MCP.